**I'm new to this. Where do I actually start a design with Claude Design? Is there one special place I have to go?**

There are three starting points, since Claude Design works inside Claude as of Anthropic's December 14, 2026 changelog announcement. You can begin a design in any Claude chat, you can begin one in Claude Code, or you can begin one from the Artifacts page. New designs open on a full canvas. A dedicated design site is not part of the process anymore: Anthropic closed claude.ai/design on December 14, 2026, and that address now opens Claude.